A ski resort's guest-help bot logs "savings captured" whenever a retry on a backup Claude model returns an answer. The bill disagrees: cached content was charged as a cache write.

Getting an answer doesn't show that fallback credit applied. This Claude API beta (header `fallback-credit-2026-07-01`) lets a retry carry the refusal's token to be credited for what the first model read from its cache, and the outcome appears in `usage.fallback_credit.status`. The bot should read that field on every retry. A value of `not_applied` comes with `reason`, which names the check that failed. The token isn't necessarily lost at that point: a corrected retry can often still redeem it within 5 minutes. Even with `redeemed`, the credit is limited to the part that the first model read from its cache.